**I want to verify a risk flag myself. Where's the raw material?**

*Skeptical by nature. Before changing our self-hosted Claude Managed Agents agent, I'd like to see what risk detection based its finding on.*

Expand the finding and look under **From the transcript**, which holds the evidence as excerpts from the flagged session. If the excerpts don't give you enough context, open one and click **Open session** to read the entire session.

You can compare that evidence with the account under **What Claude found**, which describes the act. Should the flag prove mistaken, you can dismiss it, but a dismissal can't be undone.